A school district's attendance assistant was written to expect exactly two exchanges: Claude asks for data, the app supplies it, and an answer comes back. For questions covering several schools, the second response sometimes asks for more data and the app displays nothing.

That is normal for programmatic tool calling on the Claude API, in which Claude writes code that calls your tools within a code execution container (tool version `code_execution_20260120` or later). When you return a `tool_result`, the code continues from the point where it stopped and works on what you sent. Two outcomes are then possible. The code may reach further calls, so the response pauses again with new programmatic `tool_use` blocks. Alternatively, the code finishes and Claude carries on with its turn. Build the client as a loop that keeps supplying results, along with the history, container ID and same tools, for as long as the code pauses.